Flashing new firmware onto a drone controller takes a cable, and the boards at one drone maker are plugged into a rack in its lab. The developer of the firmware-testing agent needs commands executed on that rack and wonders whether the team must therefore operate the entire agent service itself.

Claude Managed Agents has two self-hosting options of different scope. With self-hosted sandboxes, only the agent's tool calls run on your infrastructure, and Claude still runs on Anthropic's side. Self-hosted Claude Managed Agents goes much further: you host the whole service, which means the API, the agent loop, the storage and the sandboxes.

The drone maker cares only about where the commands execute, so a self-hosted sandbox on the lab machines matches the need. The larger option would suit a team that also intends to run the API, agent loop and storage.